**Q: First day integrating the Safety Cases API and nothing gets past a 400 Bad Request, whichever call I try. Is my request body malformed?**

When the 400 hits every request, start with two setup checks rather than the body of any single call.

First, confirm that the Compliance API is turned on. If it isn't, go through the Compliance API setup to enable it.

Second, confirm that each Safety Cases API request carries the `anthropic-version` header. It has to be on every request, so look at any shared HTTP wrapper or helper function that builds your headers.

Check both items, because finding one of them in order doesn't rule out the other.